The starter diligence request list and issues-memo skeleton are documents that the corporate-legal plugin's cold-start-interview skill, part of Anthropic's claude-for-legal repository, has Claude offer to draft. The offer is made at the end of the M&A module, and only when the user did not upload a request list or prior issues memo. Claude bases both drafts on what the user said about materiality and category structure, and the user can edit them and reuse them on the next deal.